**The `--yes` flag of `ant apply`**

`--yes` is the approval flag of `ant apply`, the Anthropic CLI command that syncs Managed Agents resource files. Without a terminal, such as in a coding agent's shell, the command prints its plan and exits; only `--yes` makes it apply. A coding agent adds the flag once the user has seen the dry-run plan and agreed. That plan includes whatever `claude-lock.json` (the record of applied resource IDs) already tracks, in addition to the files passed.

```sh
ant apply --yes agents/summarizer.md
```